**If the TRES feedback skill can't work out my organization, it keeps going rather than quitting, doesn't it? And can I still back out later?**

Yes on both counts. The error-handling table in `tres-request-skill-update`, the feedback skill of the TRES Finance plugin for Claude Code, says that if `get_viewer` fails, Claude continues with "Unknown org" as the submitter. `get_viewer` is the TRES MCP call that the skill uses to find the organization name. If you cancel at the preview, Claude says "No problem — feedback was not submitted" and stops. An empty description is handled differently: Claude asks again, because a description is required.